Making Claude Code work on any codebase comes down, by Anthropic's account, to a handful of habits. A developer starts by setting the context in a CLAUDE.md, keeps that context managed, makes a plan before building, converts repeated work into a skill, and hands checking over to subagents and hooks. Anthropic covers these habits topic by topic in its free workshop "Claude Code, Level 1: From Ticket to Pull Request".